A retired history teacher named Gordon is drafting a talk for his local library. His daughter told him to "just chat with Claude" for help shaping the outline, but she didn't say where to go. He searched the name and ended up with several results, unsure which one was the place for typing a question and getting an answer.

What Gordon is looking for is Chat, Claude's conversational interface, and its address is claude.ai. He enters claude.ai in the address bar to reach it.

Some of his confusion comes from the fact that Chat is one of five interfaces for Claude. The other four are Claude for iOS, Claude for Android, Claude Desktop, and the Claude Console / API. When someone refers to the Chat interface among these five, claude.ai is the location they mean.